**Session budgets in Claude Managed Agents: scope and purpose**

An agent that works unattended has no natural stopping point on cost. Claude Managed Agents (beta header `managed-agents-2026-04-01`) addresses this with the session budget, an enforced ceiling on the list cost of a single session. List cost is the token cost of every thread in the session, counted at public list prices. When the running total reaches the ceiling, the session goes idle with the stop reason `budget_reached` and keeps its files, tool state and conversation.

The scope of a budget is one run. It does not limit an organization, a workspace, or a day of traffic. Spend limits already set at those wider levels stay in force, and the session budget works alongside them as an additional control.

Budgets suit sessions that no human is watching. Three typical cases are deployments driven by cron, agents triggered by webhooks, and long multiagent jobs in which the coordinator's fan-out depends on the data it encounters.

The decision to use a budget has to be made early, because a budget can be attached only when the session is created with `sessions.create`. A session that has no budget cannot gain one later. The same rule makes removal permanent: after a budget is cleared from a session, nothing can put a cap back on that session.

An operator who runs many unattended sessions still needs to learn when one of them pauses. A client can hold each session's event stream open and watch for the idle event. For a fleet that is not being streamed, subscribing to the `session.budget_reached` webhook delivers the news without an open connection.

In the Python SDK, the `budget` parameter and the cost fields on `session.usage` require `anthropic>=0.121.0`.